**Defining who gets paged in PagerDuty: a schedule or a user**

To set up who is notified about a PagerDuty incident, each escalation step names its targets by reference. A target's `type` is `schedule_reference` for a schedule or `user_reference` for a user. Those steps go into a body sent to `POST /escalation_policies`:

```
{"escalation_policy":{"type":"escalation_policy","name","num_loops":2,"escalation_rules":[{"escalation_delay_in_minutes":10,"targets":[{"id","type":"schedule_reference"|"user_reference"}]}]}}
```

Existing policies can be found by `query`, `user_ids[]` or `team_ids[]`, ordered with `sort_by`, and expanded with `include[]` (`services`/`teams`/`targets`) on `GET /escalation_policies`. Working with a single policy uses `GET/PUT/DELETE /escalation_policies/{id}`. Anthropic's claude-tag-plugins repository lists these calls in its pagerduty-api skill reference.